A support engineer was browsing Anthropic's oncall-kit repository on GitHub and opened a file that read like a chat log from a real outage. It had two named participants, Jordan Lee and Dan Kovac, a 02:24 timestamp, and a root cause. She wanted to know whether she could cite it in a talk as something that had actually happened to an engineering team.

She could not. The file is `test-fixtures/corpus/threads/INC-2009.md`, and its heading states its status directly:

```
# INC-2009 — 2026-06-17 (FICTIONAL — test fixture)
```

INC-2009 is a made-up incident thread that serves as a test fixture. The people, the date of 2026-06-17 and the events in it are all invented. In her talk she could describe it accurately as a fictional example from the oncall-kit repository, and not as a report of a real incident.